**Why redo arithmetic that the runner already did?**

*The runner writes a summary score into a manifest. Recalculating it by hand feels redundant to me after years of doing this.*

Recalculate it anyway. When hill-climbing a Claude-powered app on an eval with the `/claude-api hillclimb` workflow, derive the headline number that you will report from the per-instance values in `results.jsonl`, the per-case results file, and do not trust an aggregate field in a manifest. Aggregation mixups, such as a sum where a mean was intended, produce phantom results that look exactly like a breakthrough until someone hand-checks them. Working from the raw per-case values exposes that kind of error, which is why the recomputation is one of the must-pass checks before round 1.